Whether a plan's monthly included API credits exceed $200 USD decides the minimum usage tier of the linked Claude Console organization. Claude Max ($100 USD) and Ultra (exactly $200 USD) don't exceed that figure, so linking them brings at least the Start tier. A Team plan with three Standard seats and two Premium seats receives $260 USD a month, which is over the threshold and brings at least the Build tier.